**Hi all! I'm budgeting a research assistant built on Claude Fable 5 and can't decide between `medium` and `low` effort. What does each one save, and what does each one cost me in accuracy?**

Anthropic measured both settings for Claude Fable 5 on WideSearch, DeepWideSearch, BrowseComp and GDPval:

- `medium` reached the default effort's accuracy for about 70% to 87% of the default's cost.
- `low` took a third to a half off the cost per task and gave up 1 to 3 points.

On those four benchmarks, `medium` was the saving with no measurable accuracy loss, while `low` was the deeper cut with a small one. Treat the ranges as a guide and check them on your assistant's real tasks, since models might have seen public benchmark tasks in training.